**When the Console offers no way to mark a key as one customer's**

Close the dialog box and switch to the Admin API. That is the fallback for a platform adding a customer-held Enterprise Frontier Safeguards (EFS) key on Claude Platform when the expected option is missing. Normally the work happens on the Claude Console's Data retention page, after the platform has confirmed that the key belongs to the customer: **Add key**, listed under **Encryption keys**, opens a dialog box where the option to select reads **Use this key exclusively for one of your customers**.